**Telling Recipe360 from recipe360: a comparison**

The Claude marketplace on claude.com lists a plugin called Recipe360 that includes two items with nearly the same name. The capital letter is what separates them in writing. A term needed for both is *recipe*, meaning a person's repeatable data workflow.

| | Recipe360 | recipe360 |
|---|---|---|
| Spelling | It has a capital R, like the plugin itself. | It is written entirely in lowercase. |
| How the listing describes it | It runs on the user's computer. | It runs a person's recipes through Recipe360. |
| Relationship | Recipes are run through it. | It is the item that runs the recipes through Recipe360. |

Only recipe360 comes with guidance on when to use it. According to its description, it is meant for cases where the person asks to run, repeat, review or audit a data workflow. A request such as "repeat my data workflow" falls under that guidance, and so does a request to audit one. The same description states the intended outcome, which is a result that is identical every time, on any model, with proof.

For the plugin as a whole, the listing makes a closely matching claim in its headline. It says that a person's AI runs their data workflows the same way every time and on any model, and that there is a record of every run. The headline adds a point about location as well: the person's data stays on their own computer. That is also where the capitalized item, Recipe360, is said to run.